**Three ways to get the same 404**

A mentoring platform's developer holds an Enterprise Admin API key that can read messages sent with user profiles, which is true of some such keys in some organizations. Even so, reads of flagged messages fail unpredictably, and each failure is a 404.

On Claude Platform, the Safety Cases API (beta, part of the Compliance API) reads messages listed in a Safety Case, Anthropic's notice about flagged messages. With this kind of key, the `anthropic-user-profile-id` header has to suit each message. A message with a user profile needs that profile's ID, and any other message needs no header. Three mistakes each return a 404:

1. Omitting the ID for a message with a user profile.
2. Sending another user profile's ID.
3. Sending an ID for a message without a user profile.

Logging the header value per read shows which one occurred.